A technical trainer, Daniel, is preparing a workshop on Zoom integrations and asks what practical lessons come from studying working example code. The Rivet SDK skill in the partner-built Zoom plugin for Claude states what it took from validating the Zoom Rivet samples, and the list has three entries.

The first is multi-module port segregation and webhook endpoint mapping. It rests on two confirmed findings: multi-module samples use a unique port per module, and webhook callbacks require the `/zoom/events` suffix. The second is distinct auth patterns by module, meaning the skill handles authentication module by module. The third is a set of sample-derived operational gotchas for ngrok and for OAuth install.

Daniel can organize his workshop around these three topics, noting to attendees that the skill derived them from sample repositories such as `zoom/rivet-javascript-sample` and `zoom/isv-rivet-starter`.